**The `/auth` route in the Zoom plugin's state + PKCE example**

The `/auth` route in the combined state + PKCE example of the Zoom plugin's OAuth guide (a partner-built plugin in Anthropic's knowledge-work-plugins repository) generates its security values before redirecting the user to Zoom. It creates `state`, the CSRF (Cross-Site Request Forgery) protection value, from 16 random bytes encoded as hex and saves it in `req.session.oauthState`. It then generates a PKCE pair, which protects against authorization code interception, and saves the verifier in `req.session.pkceVerifier`.

```javascript
const state = crypto.randomBytes(16).toString('hex');
req.session.oauthState = state;

const { code_verifier, code_challenge } = generatePKCE();
req.session.pkceVerifier = code_verifier;
```